An application can connect to Zoom Phone by hosting an iframe that uses postMessage, by combining REST calls with webhooks, or by launching a URI of the `callto`, `tel`, `zoomphonecall` or `zoomphonesms` kind. These three integration surfaces are called Smart Embed, REST + webhooks and URI launch in the Zoom plugin's `build-zoom-phone-integration` skill, found among the partner-built plugins in Anthropic's knowledge-work-plugins repository.